The beta for giving Claude tasks in voice mode runs in Claude for iOS and Android, Claude Desktop, the web and CarPlay. Anthropic listed these platforms in its December 11, 2026 changelog entry, along with the Pro, Max, Ultra and Team plans. The feature lets a user ask Claude aloud to make or update a document, presentation or spreadsheet and keep talking while it works.